The supported-models list for Anthropic's Claude Platform tutorial "Build an agent that thinks across tool calls" names these IDs, grouped here by family:

- Fable: `claude-fable-5-2`, `claude-fable-5-1`, `claude-fable-5`
- Mythos: `claude-mythos-5-2`, `claude-mythos-5-1`, `claude-mythos-5`, `claude-mythos-preview`
- Opus: `claude-opus-5-6`, `claude-opus-5-5`, `claude-opus-5`, `claude-opus-4-8`, `claude-opus-4-7`, `claude-opus-4-6`, `claude-opus-4-5-20251101`
- Sonnet: `claude-sonnet-5-6`, `claude-sonnet-5-5`, `claude-sonnet-5`, `claude-sonnet-4-6`
- Haiku: `claude-haiku-5-5`, `claude-haiku-4-5-20251001`

The tutorial's Python code, an inventory agent that reasons between tool calls, sends its requests to `claude-opus-5-6`.